**Python example: a mid-conversation system message with automatic prompt caching**

*Got a Python SDK snippet for adding a system instruction mid-chat on Claude with caching on?*

Set the top-level `cache_control` to enable automatic caching, then append a `role: "system"` message after the newest user turn:

```python
client = anthropic.Anthropic()

response = client.messages.create(
    model="claude-opus-5-6",
    max_tokens=1024,
    cache_control={"type": "ephemeral"},
    system="You are a code review assistant. Be concise.",
    messages=[
        {"role": "user", "content": "Review process() in utils.py for performance issues."},
        {"role": "assistant", "content": "For large inputs, consider a generator."},
        {"role": "user", "content": "Now review the calling code that invokes process()."},
        {"role": "system", "content": "From now on, every suggestion must include explicit type annotations."},
    ],
)
```

The top-level `system` prompt and earlier turns are untouched, so a prefix cached by the previous request can still be read. A conversation this short is below the minimum cacheable prompt length, so cache hits begin only once it grows.